Writing out by hand the list of trusted repos, buckets, and domains for Claude Code's auto mode can be skipped. Claude Code will save the `autoMode.environment` entries to `~/.claude/settings.json` itself, on the condition that the user accepts a proposed draft. The draft comes from the guided setup command `/auto-mode-setup`, which prepares the entries for the user to approve.